**Q: As far as I know, a prompt caching breakpoint in the Claude API only ever lasts five minutes. Is there really no longer option? And how do I mark the breakpoint?**

Five minutes is the default, but one hour is also available. In the Messages API, you create a cache control breakpoint at a content block by adding `cache_control` with `type: "ephemeral"` to that block. The optional `ttl` field sets the breakpoint's time-to-live and accepts two values: `"5m"` for 5 minutes and `"1h"` for 1 hour. If you omit `ttl`, it defaults to `"5m"`. This text block asks for the longer duration:

```json
{
  "type": "text",
  "text": "Hello, Claude",
  "cache_control": {"type": "ephemeral", "ttl": "1h"}
}
```